Some forward proxies demand credentials. For an MCP tunnel stack in Claude Enterprise, the better answer to such a proxy is a rule that admits the stack with none. Helm installs have a firm reason for this: the forward proxy's address ends up stored in the Helm history and in the pod spec. Keep credentials out of the value of `HTTPS_PROXY`, the variable that holds the address:

```yaml
setup:
  extraEnv:
    - {name: HTTPS_PROXY, value: "http://proxy.example.corp:3128"}
```